Suppose an incident is being handled in a private Slack channel, or in a channel whose name fits the on-call prefix but where Claude is missing. Claude Tag on-call setup (Team and Enterprise plans) lets an organization name channels directly, define a channel-name prefix, or do both. For these two situations, the way to bring Claude in is a command entered in that channel in Slack:

```
/invite @Claude
```